Near the end of configuring her clinic's tools, a housing law professor wonders whether she will get to check what was recorded and see what her students will see. The cold-start-interview skill in the legal-clinic plugin, part of Anthropic's claude-for-legal repository, covers both in its last two steps. When writing the clinic's context file at `~/.claude/plugins/config/claude-for-legal/legal-clinic/CLAUDE.md`, the skill tells Claude to show her the supervision choice and the practice-area templates for confirmation. It then tells Claude to offer a preview of the command that students run to onboard:

```
/legal-clinic:ramp
```

Every other legal-clinic skill and every student who runs that command reads from the same CLAUDE.md, so what she confirms applies across the clinic.